**`agents/daily-brief/` in the Daily brief quickstart**

`agents/daily-brief/` is the directory of the Daily brief quickstart (anthropics/claude-quickstarts) that defines its Claude Managed Agents resources. It holds six resource files: one agent, one environment, two memory stores, one vault and one deployment. The `ant apply` command of the `ant` CLI reconciles these files. Among them are `agent.md`, `environment.yaml`, `vault.yaml` and `deployment.md`.